**Q: When I resolve an alert through PagerDuty Events API v2, I can skip the summary and severity, correct?**

Correct. For `acknowledge` and `resolve` events sent to `POST /v2/enqueue`, only three fields are required: `routing_key`, `event_action` and `dedup_key`. That rule comes from the endpoint reference in the `pagerduty-api` skill of Anthropic's claude-tag-plugins repository. The `payload` object, which is where `summary` and `severity` live, is therefore not needed for those two actions. A minimal acknowledge event reads as follows, and a resolve event differs only in using `"resolve"` as the action:

```json
{
  "routing_key": "<32-hex-char integration key>",
  "event_action": "acknowledge",
  "dedup_key": "..."
}
```